**What does `"best": {"round": 1, ...}` mean when `current_round` says 2? Is my hill-climb state file out of sync?**

It's consistent. When you iterate a Claude app against a fixed eval with `/claude-api hillclimb`, `_state.json` tracks the round you're on separately from the best round so far:

```json
{ "current_round": 2, "reps": 2,
  "approve_each_round": false,
  "best": {"round": 1, "test_score": 0.70},
  "train_ids": ["case_01", ...], "test_ids": [...] }
```

The loop is on round 2, and round 1 leads with a test score of 0.70. `best.round` is 0-indexed, with 0 meaning the baseline. `reps` is the number of runs per case, `approve_each_round` records whether each diff gets a yes/no before running, and the two id lists define the train and test splits. Only those split ids are required.